When a Claude API application responds too slowly, a developer needs a method for measuring the delay and a set of options for cutting it. The Claude Platform documentation gives both on a single page. Retrieve `https://platform.claude.com/docs/en/test-and-evaluate/strengthen-guardrails/reduce-latency.md` to read the measurement advice and the listed techniques; this is the Reduce Latency page.